Tracking when a Security posture attestation is due to end cannot depend on a new event showing up that day, because the Activity Feed of Anthropic's Compliance API does not produce an activity for every end date that arrives. The due day itself is available on `org_security_control_attestation_updated` activities as an ISO 8601 date, counted in UTC. Attestations that were cleared, or saved without an end date, have none. The field that holds it is `review_date`.